CCPA / CPRA (California Consumer Privacy Act / California Privacy Rights Act) response timelines appear in the `compliance-check` skill of Anthropic's Legal Productivity Plugin as two steps. Receipt of a consumer request must be acknowledged within 10 business days. A substantive response is due within 45 calendar days, and that period can be extended by 45 days with notice. The skill recommends verifying current requirements with authoritative sources.